**Does `strict: true` on a tool change what is retained?**

*I know the data retention terms for Claude's schema-following JSON responses, but I use tools with `strict: true` instead. Surely that's a separate mechanism with separate rules?*

The two share the mechanism and the terms. Strict tool use, meaning `strict: true` set on tools, runs through the same grammar pipeline as structured outputs, the Claude Platform feature that makes a response follow a JSON schema sent with the request. The zero data retention (ZDR) terms for structured outputs therefore cover strict tool use as well. Under them, prompts and Claude's outputs are not stored, and only the JSON schema is cached, for up to 24 hours since last use. ZDR eligibility is qualified, and restrictions apply to Covered Models.